**Q: Beginner question: if I count tokens for a conversation that has async tools, am I only counting what I typed into `messages`?**

No, the count covers more than your own text. Token counting on the Claude API supports async tools (tools whose calls can deliver results later) and follows the same rules as a Messages request. A count includes three items that are easy to overlook:

* The wait tool, which Claude calls to wait on async calls
* The text that the API adds to results
* Any call that Claude still receives after a compaction summary

An estimate built only from the strings that you wrote would miss the text that the API adds to results, so use the token count when you size an async tool request.